**The sign-in prompt during tool discovery (Claude for Government)**

Tool discovery, the Claude for Government connector wizard's attempt to list an MCP server's tools, can ask the administrator to sign in to the server. That credential is used a single time, in the administrator's browser, for the probe, and it is never stored. It is separate from the **Authentication** choice on the wizard's Server step, which is what controls how members authenticate later.